Monday morning, every agent at a travel-insurance quoting service is refused at once. Nobody touched Keycloak, but the operator upgraded the agents' servers over the weekend without saying so.

One thing to check is whether two values changed in the workload authorization grants that the self-hosted Claude Managed Agents deployment signs. The Keycloak realm depends on both:

* `sub`: each agent's user stores it as **User ID** on the **Identity provider links** tab.
* `platform`: a client profile's `jwt-claim-enforcer` executor limits it to `managed_agents`.

With a new `sub`, grants fail until the administrator updates the links. With a new `platform`, they fail until the profile is updated. For this reason, the Keycloak administrator has the deployment's operator tell them before an upgrade. The realm's tests are also repeated after any upgrade, while no agent works.